The inventory app that Priyanka maintains won't even start on a fresh machine until its dependencies are installed and a test database has been created. New hires follow a page of instructions for this. She doubts that a remote coding agent could test anything without someone walking it through the same steps.

In a Claude Code cloud session, where Claude works on her GitHub repository in a cloud virtual machine, Claude prepares the environment first. It runs any setup commands she has defined in the repository's configuration. Those commands can install dependencies, set up databases or carry out other initialization steps that the project needs. The condition is that she has defined them, so Priyanka puts the dependency install and database creation in the repository's configuration. Claude begins the task once the environment is ready.